**Why is Claude for Excel asking me to type a model ID when I sign in?**

*I entered the gateway URL and token that IT gave me, and now it wants a model ID. I expected it to find the models by itself.*

It tries to. When your organization's LLM gateway uses `gateway_api_format: anthropic`, the Claude Office add-in (Claude for M365) requests the model list with `GET /v1/models`. It usually prompts for a model ID at sign-in in two situations: the response lists no Claude models, or the gateway refuses or doesn't answer the test requests sent to the listed models.

The prompt doesn't appear for every failure. If `GET /v1/models` itself fails, for example, sign-in stops with an error and no model ID can be entered.